Self-hosted environments let Claude Code cloud sessions run on your organization's infrastructure. They are intended for cloud sessions that must run inside your network. Setup consists of deploying runners and is available on Team and Enterprise plans. To use a self-hosted environment, start a cloud session and pick your organization's environment.